**`ANTHROPIC_API_KEY` and related variables in the Compose terminal**

`ANTHROPIC_API_KEY`, `ANTHROPIC_AUTH_TOKEN`, and `ANTHROPIC_BASE_URL` are passed by Docker Compose to the `cma-server` service of self-hosted Claude Managed Agents. After a database restore, therefore, start that service from a terminal with none of them set, and export `COMPOSE_FILE` there if you exported it for the stack. Start `cma-server` rather than the whole stack, adding the load balancer `lb` if you use `docker-compose.scale.yml`. If you replaced the server API key, put the new one in `CMA_SERVER__API_KEY` in the starting release's `.env` beforehand; otherwise the old key becomes valid again.